An engineer studying how the Zoom plugin for Claude is laid out notices two files for the Windows meeting material and wonders which one matters. He also asks whether a skill is incomplete if it lacks a preflight checklist.

The Meeting SDK Windows runbook, part of the partner-built Zoom plugin in Anthropic's knowledge-work-plugins repository, answers both questions in its "Skill Doc Standard Note." The skill's entrypoint is `SKILL.md`. The runbook, `RUNBOOK.md`, is described as "an operational convention (recommended), not a required skill file." The engineer should therefore treat `SKILL.md` as the place where the skill begins, and read `RUNBOOK.md` as a recommended companion that offers quick checks before deep debugging of a Zoom Meeting SDK app on Windows.